**Managed Agents + uploaded files: which platforms, which models?**

Three platforms, every model. The Files API, Anthropic's upload-once storage that identifies each file by a `file_id`, is available with Managed Agents on all models on the Claude API, Claude Platform on AWS, and Claude Models on Google Cloud (Anthropic managed).

An agent session can take an uploaded file in two ways. You can mount it in the session's sandbox as a session resource, where it appears read-only under `/mnt/session/uploads`. Alternatively, put its `file_id` in an `image` or `document` block of a `user.message` event. Output travels back through the same API: anything the agent writes to `/mnt/session/outputs/` can be downloaded with the Files API. Microsoft Foundry (hosted on Anthropic) is not among the platforms listed for this pairing.